**Q: The Zoom plugin's raw video example sets 1280x720 at 30 fps in its constructor. So that's what it always sends?**

No, those are only constructor defaults, and they get replaced. In the Zoom Video SDK for Windows, `IZoomVideoSDKVideoSource::onInitialize` receives three arguments: an `IZoomVideoSDKVideoSender*` (the object used to send frames), an `IVideoSDKVector<VideoSourceCapability>*` listing supported capabilities, and a suggested `VideoSourceCapability&`. The Send Raw Video example in the Zoom plugin from Anthropic's knowledge-work-plugins repository stores the sender and adopts the suggestion's `width`, `height` and `frame`, where `frame` is the frame rate:

```cpp
m_sender = sender;
m_width = suggest_cap.width;
m_height = suggest_cap.height;
m_fps = suggest_cap.frame;
```